Choosing the client type in the identity provider

Ines manages her company's identity provider (IdP) and gets a ticket asking her to register an application for Claude Desktop on 3P, which will use in-app Workforce Identity sign-in to reach Google Cloud's Agent Platform (formerly Vertex AI). Out of habit she starts creating a client with a secret, then wonders where the secret would go.

It has no place in this flow, because the app does not send a client secret. Ines registers a native OAuth client that is public, meaning it uses no client authentication, and she makes PKCE required.

She also needs to know where the sign-in returns. The redirect lands on the user's own machine:

```
http://127.0.0.1:<port>/callback
```

The operating system chooses `<port>` on each sign-in. An IdP that demands an exact URI needs a fixed port, set through the `redirectPort` field of `inferenceVertexWorkforceOidc`.